"Introduction to Claude Tag" is a Claude Academy course of 11 lessons and 1 quiz, with a length of 2.5 hours. Its subject is Claude Tag, the product that brings Claude into a team's Slack workspace. The course teaches where to hand Claude Tag work, how to steer and correct it, and the habits that help a person and their team get more from it over time.